**Could someone show me, in Python, what a good "what to extract" spec looks like for summarizing a sublease with Claude?**

A plain list of strings works. Each string names a category of the agreement and spells out its sub-items in parentheses:

```python
details_to_extract = [
    "Parties involved (sublessor, sublessee, and original lessor)",
    "Property details (address, description, and permitted use)",
    "Term and rent (start date, end date, monthly rent, and security deposit)",
    "Responsibilities (utilities, maintenance, and repairs)",
    "Consent and notices (landlord's consent, and notice requirements)",
    "Special provisions (furniture, parking, and subletting restrictions)",
]
```

These six entries are an example of key points you might want from a sublease agreement, so adjust them to your needs. The list exists because a document has no single correct summary, and naming the details gives Claude clear direction about what to include.